**I tagged @Claude in our Slack channel with a task and it didn't seem to know anything about our repo conventions. Isn't the repo already loaded?**

No. Every Claude Tag session begins in a fresh sandbox with no repository checked out, and your message is simply the task Claude starts on. The repository's Claude Code configuration, such as `CLAUDE.md`, takes effect only after Claude clones the repository. Two conditions trigger the clone: your Slack message has to name the repository, and an admin must have granted that repository to the channel. If you left the name out, Claude worked without the repository and its conventions. Name a granted repository in your message, and if the one you need hasn't been granted to the channel, ask an admin.